**Q: Hi all, I've inherited our MCP tunnel on Claude Enterprise and found notes about `tls.crt` and `tls.key`. When are those my responsibility, and what goes in each?**

The server certificate requirements, including those two files, apply only when you are the one issuing the server certificate. If you don't issue it, those requirements don't apply to you.

When you do issue it for a Claude Enterprise MCP tunnel, the files are:

- `tls.crt`: the server certificate, PEM-encoded.
- `tls.key`: its key, PEM-encoded, with no passphrase.

A passphrase-protected key misses the requirement. The certificate has further rules to meet, such as being within its validity period and being signed directly by a certificate authority (CA) that is active on the tunnel.